**Q: If I give Claude a shell and a file editor next to computer use, are those bundled into the computer use overhead?**

They are not bundled. On the Claude API, the bash tool and the text editor tool carry their own token costs when you use them alongside computer use. Browser use works the same way: adding the computer use tool, the bash tool, the text editor tool or tools you define yourself brings each one's separate cost. As an example, on Claude 4.7 and later models and Claude Mythos Preview, the bash tool definition adds 325 input tokens and `text_editor_20250728` adds 974. On Claude 4.6 and earlier models the figures are 244 and 745.